Green text in the custom bar at the bottom of Claude Code starts with a short sequence that the script prints as part of its output:

```text
\033[32m
```

Plain text is not the only thing a status line script may write to stdout, and color is one of the options, on the condition that your terminal supports it. Sequences of this kind are ANSI escape codes.